Inference hooks, the Claude Enterprise feature in which a server hosted by the organization allows or denies prompts according to policy, also runs in Claude Duet. This coverage comes with a caution. An organization should test its policy in Claude Duet first, and only then rely on that policy to block requests.